The Messages API is the way of building with Claude in which the developer writes each request and, when building an agent, writes the agent loop too. The Claude Academy course on giving Claude the right context uses the Messages API in its lessons. Claude Managed Agents, in beta, is the other way to build, and it runs the loop for the developer.